Through the role ending in `verify`, Anthropic writes, reads, and deletes test objects and their versions under `verify/` in your Amazon S3 bucket, and lists object versions there. This IAM role is part of Enterprise Frontier Safeguards (beta) customer-owned storage. It also reads the bucket's configuration, and it can list `inventory/` and read the inventory report manifests under that prefix. On the bucket's KMS key it has `kms:GenerateDataKey`, `kms:Decrypt`, and `kms:DescribeKey`. None of the other six roles has `kms:DescribeKey`.